With a folder of historical support tickets and a green light from her manager, a developer at a car insurance comparison site is ready to try sorting customer messages with Claude. She has not yet settled on where to begin building the workflow or checking how well it performs.

The Claude Console is the place to start. It can be used to begin both building and evaluating a Claude ticket routing workflow, and it is available at:

https://platform.claude.com/dashboard

Her historical tickets serve as the sample set for testing. For the evaluation to mean something, she also needs clear thresholds that define a good result. Example thresholds are 95 percent accuracy out of 100 tests and an average 50 percent reduction in cost per classification, across 100 tests, compared with the current routing method.